**Getting ideas for what to start in a project**

A user who isn't sure where to begin in a Cowork project can ask Claude what to start, and this works in any project, not only the first. No work begins from the answer until the user picks an item; selecting a suggestion is what opens a thread on it. Such suggestions are available in Claude Desktop when the organization has deployed it with its own model provider and the project coordinator is turned on.